A developer with a Claude Code session open in one terminal might install a plugin from a second terminal using `claude plugin install`, or have a SessionStart hook do the installation. Since version 2.1.337, the open session is able to load plugins that arrive by either route. The step that is no longer required for them is running `/reload-plugins`.